**100 per day per user, reset at 00:00 UTC**

One hundred per day for each user is the ceiling on creating and updating Zoom meetings and webinars, as stated by the Zoom plugin in its rest-api skill. The count starts over at 00:00 UTC. The figure appears in the plugin's meeting lifecycle example, a file in Anthropic's knowledge-work-plugins repository on GitHub that walks through creating, updating and deleting meetings with the Zoom REST API, under the heading "Per-User Daily Limit".